A conference organizer is planning a panel on programming tools that do work on their own instead of only helping, and she wants a vendor's view to frame it. Bito CEO Amar Goel offered one in Anthropic's case study on Bito. He said, "Bito Wingman pushes the boundaries of 'coding' in 2025," referring to Bito's coding agent. The case study presents the remark as highlighting a shift from assistive tools to agentic systems that act on developers' behalf. Goel also tied this direction to the company behind Claude: "Anthropic's innovation and platform accessibility are crucial to Bito's mission to redefine developer productivity." The organizer can use the first quotation, which is about 2025, for the panel's theme and the second to show what Goel said Bito relies on.